To print a running status line while Claude reasons, a Messages API request needs streaming, the display value `"titles"` inside the `thinking` field, and the beta `thinking-display-titles-2026-12-01`. In the Python SDK, those map to `client.beta.messages.stream`, the `thinking` argument and the `betas` list:

```python
client = anthropic.Anthropic()

with client.beta.messages.stream(
    model="claude-opus-5-6",
    max_tokens=16000,
    betas=["thinking-display-titles-2026-12-01"],
    thinking={"type": "adaptive", "display": "titles"},
    messages=[{"role": "user", "content": "Plan the rollout of a new billing service."}],
) as stream:
    for event in stream:
        if event.type == "thinking":
            print(event.thinking, end="", flush=True)
```

The lines that this Claude Opus 5.6 request prints are thinking titles, a beta feature. A request that doesn't stream can't get them, and the API then handles `"titles"` as `"omitted"`.